**A half-written tool call: look at it, don't return it**

When a Claude API response pauses partway through a `tool_use` block, the Resumable Messages beta shows the fragment as `incomplete_tool_use`. The same prefix rule yields `incomplete_server_tool_use`, `incomplete_mcp_tool_use`, `incomplete_text`, `incomplete_thinking` and `incomplete_connector_text`, and a parser should expect that new types can appear. Resuming doesn't depend on any such fragment, and putting one into `messages` is not allowed. These purely informational items are found in the response's `incomplete_content` list.